# Questions about paths and approval prompts in Claude Code

**Why does Claude Code ask before switching into my existing worktree?**

The `EnterWorktree` tool normally creates an isolated git worktree and switches into it, but with a `path` it enters an existing one. If that worktree is outside `.claude/worktrees/`, you get an approval request first, because the session's write access and working directory would move there.

**Can `path` point to a worktree of a repository nested inside mine?**

On first entry, yes. The target can belong to the current repository or to a repository nested within it. A self-hosted environment running v2.1.352 or later can refuse a nested repository, though.

**Why is `EnterWorktree` missing, or why are its calls refused?**

Check `permissions.blockWritesOutsideWorkingDirectories`. While that setting is on, Claude Code removes both `EnterWorktree` and `ExitWorktree` or refuses calls to them.

**I was prompted to allow a search in some directory. Does that directory exist?**

Not necessarily. For the Glob tool (file names) and the Grep tool (file contents), Claude Code settles permission first and checks whether the search location exists afterward. A `path` outside the working directories goes through the read-permission check even when nothing is there. The prompt tells you which location Claude asked to search, and it is no evidence that the location is on disk.